**`search_result` blocks in a user message**

A `search_result` block is a Claude Messages API content block that carries a source, a title and text that Claude can cite. Placed directly in a user message, it can share the `content` array with any other kind of block. A `text` question is the usual companion, and image blocks or document blocks can be added in the same way. The freedom applies to the user message's own content. A `tool_result` block has a stricter rule and cannot mix search results with other block types.

```json
{
  "role": "user",
  "content": [
    {
      "type": "search_result",
      "source": "https://docs.company.com/overview",
      "title": "Product Overview",
      "content": [{ "type": "text", "text": "Acme Dashboard is a monitoring tool for distributed systems." }],
      "citations": { "enabled": true }
    },
    { "type": "text", "text": "What does Acme Dashboard do?" }
  ]
}
```